An infrastructure lead at an electronics retailer already reaches Claude through the company's cloud provider, and she asks whether a commerce assistant can use that same route.

The runtimes in Anthropic's commerce-agents repository allow for this in two ways. The runtimes take any `anthropic` client through the `client=` argument, so she can pass in a client of her choosing. The Agent SDK runtimes take the platform from the CLI environment, so on that path the choice is made in the environment.

The guide for her setup is `docs/deployment.md`. It covers GCP Vertex AI, AWS Bedrock, Microsoft Foundry and gateways, so it applies whether her company uses one of those three platforms or sends its traffic through a gateway.